The budget has run out on a tuning effort for a Claude-powered podcast show notes generator. The working branch holds round seven, round four scored highest on the cases nobody read while iterating, and the draft summary leads with a large gain on the training cases.

Under the hill-climbing workflow for Claude apps (`/claude-api hillclimb`), the codebase is put at the version that won on the test split, so the branch goes back to round four. The headline is the test-score delta, baseline versus winner. No extra run is needed for this, because both numbers already exist from the per-round runs. Train improvement is supporting detail.

Each test score is reported with a confidence interval. If the delta is within noise of zero, meaning the intervals overlap or a paired test over cases isn't significant, the report says so plainly and recommends not merging.